**A Claude API 429 that retries don't clear**

When 429 responses persist and lack a `retry-after` header, the organization may have reached the monthly spend cap for its usage tier. Retrying doesn't get past that condition, since the Claude API goes on rejecting calls until access resumes. Both this cap and a rate limit surface as `rate_limit_error`, so code should inspect the error code to decide which one it is facing.